**Sign-in refresh rules override the billing ones**

The refresh rules for signing in with Claude, a Beta Service, are separate from those in "OAuth endpoints and parameters" and "Refresh the OAuth tokens". Those two cover billing connections only, so the sign-in rules replace them for sign-in apps. One sign-in rule concerns replacement: each refresh response carries a new `refresh_token`, and the previous one stops working without any grace period.